**Do screenshots that came from an MCP tool use up my image allowance in later Claude API requests? I didn't upload them myself.**

Yes, once you send them back. With the MCP connector, a Messages API beta that calls tools on remote MCP servers, the `mcp-client-2026-11-21` header returns tool images as `image` blocks inside `mcp_tool_result` blocks. You continue such a conversation by sending the assistant message back unchanged, so those images become part of your next request. They then count toward that request's image limits, even though a tool produced them.

In a long conversation where a tool returns a screenshot or chart on many turns, include those returned images when you estimate how close a request is to the limits.